Priya is a graduate student studying how people take turns in conversation. She needs the unprocessed sound and picture from live video sessions for her own analysis code, and she also wants to play a prepared audio prompt into the session at set moments.

The Zoom Video SDK for Linux handles both directions, as described in the `video-sdk/linux` skill of the Zoom plugin in Anthropic's knowledge-work-plugins repository. Raw data access captures raw audio and video frames, with video in YUV420 format and audio in PCM format, so her code should expect those two formats. Raw data injection goes the other way and sends custom audio or video into a session, which covers her prompts. If she later wants participants to see something, the SDK can also share screens or inject custom share sources.